After switching off automatic sound connection at join time, a contractor working on a Windows video kiosk needs to know where to turn the sound on instead.

The Zoom plugin's Windows Video SDK guide, in Anthropic's knowledge-work-plugins repository, puts that step in `CustomZoomDelegate::onSessionJoin()`. The delegate is the class that receives the SDK's callbacks, and `onSessionJoin` is the callback for a joined session, the point at which the guide says connecting audio is safe. The code first checks that the `m_pManager` pointer is non-null, then gets an `IZoomVideoSDKAudioHelper*` through `m_pManager->GetSDK()->getAudioHelper()`, and finally calls `startAudio()` on it. This goes with setting `sessionContext.audioOption.connect = false` before the join.

```cpp
void CustomZoomDelegate::onSessionJoin() {
    if (m_pManager) {
        // Now safe to connect audio
        IZoomVideoSDKAudioHelper* audioHelper = m_pManager->GetSDK()->getAudioHelper();
        audioHelper->startAudio();
    }
}
```